Players of a text adventure game complain about waiting for the narrator's next reply. The game's C# server calls Claude Opus 5.5 (`claude-opus-5-5`), and the developer wants quicker responses while staying on that model.

Fast mode on the Claude API is the feature to turn on. In the C# SDK, it takes one property, `Speed = Speed.Fast`, set on `MessageCreateParams` in a non-beta `client.Messages.Create` call:

```csharp
var response = await client.Messages.Create(new MessageCreateParams {
    Model = "claude-opus-5-5",
    MaxTokens = 4096,
    Speed = Speed.Fast,
    Messages = [new UserMessageParam { Content = "I open the cellar door." }],
});
```

Because the call goes through `client.Messages`, she uses the `Speed` and `MessageCreateParams` types from the `Anthropic.Models.Messages` namespace. The beta namespace defines types with the same names, and importing both makes those names ambiguous.